An engineer configuring Enterprise Frontier Safeguards (EFS, beta) on Google Cloud's Agent Platform works from two documents. To see which models are supported and what the enrollment steps are, the engineer opens Google's EFS documentation. To follow every step of setting keys and buckets, to satisfy what the beta data controls API requires (such as proving ownership of projects), and to opt the project in, the engineer uses the setup guide obtained from the Anthropic account team.